**Wrapping a schema twice before a PHP request to Claude**

A schema array gets two layers on its way into a structured outputs request in the Claude PHP SDK. The inner layer marks it as a JSON output format, and the outer layer places that format in the request's output config. Splitting the nesting into separate statements makes the order visible: the array in `$schema` goes to `JSONOutputFormat::with()` as `schema:`, and the result goes to `OutputConfig::with()` as `format:`.

```php
use Anthropic\Messages\OutputConfig;
use Anthropic\Messages\JSONOutputFormat;

$format = JSONOutputFormat::with(schema: $schema);
$outputConfig = OutputConfig::with(format: $format);
```